Changing the guest policy on the Slack defaults (Claude Tag's **Slack** page in claude.ai) is one of several edits with no route through the beta Claude Tag API, which serves Claude Enterprise organizations only. Disconnecting a workspace or Grid and attaching a Claude Tag Bundle to a group direct message are others. The API lacks them regardless of mode, and the manual route is refused under Claude Tag read-only mode, so an organization owner has to turn that mode off first.